**Tracing an `fdrl_...` value back to its rule**

Deploying an MCP tunnel with programmatic access calls for an ID beginning `fdrl_`, which the tunnel does not store. It belongs to an org-level federation rule and is listed on the Workload identity page's **Rules** tab in the Claude Console. The rule is the one you chose in the **Federation rule** picker, or made with **Create federation rule**, and it must have the scope `workspace:manage_tunnels`. MCP tunnels are in research preview on Claude Platform.